**When the transparency log does not supply the right proof**

A `400`, `401`, or `403` on the inclusion proof request for an Access Transparency event that your Activity Feed served counts as a verification failure. So does a proof whose `leaf_index` is not the one asked for. A third case applies when checking a file of held events: the newest signed checkpoint covered the event's index before checking began, yet the wait ends with no proof. For the transparency log (beta), Anthropic's verifier `axt-verify` reports all three as exit status `1`, the last in its `events FILE` command.